The SDK tool runner, which automates Claude's tool-use loop, is in beta on every platform that supports it. Those platforms are the Claude API, Amazon Bedrock, Amazon Bedrock (bedrock-runtime), Claude Platform on AWS, Claude Models on Google Cloud (Anthropic managed), Claude Models on Google Cloud (Google managed), and Microsoft Foundry.